`.archive()` in Claude Managed Agents is permanent on every resource, and no unarchive operation exists. An archived agent, environment, session, vault or credential becomes read-only. An archived memory store blocks writes. Because the step cannot be reversed, it is not routine cleanup: it should not be called to tidy up a session or a production agent, environment, vault or memory store. An assistant or tool acting for a user archives or deletes only when that user explicitly asks.